A nightly job writes product descriptions for an online bicycle shop. When calls fail, the Java code searches the exception's message for words like "rate" to decide what went wrong, and the operations dashboard lumps most failures under "other".

The Claude Java SDK has a method meant for programmatic error classification. `AnthropicServiceException`, from `com.anthropic.errors`, exposes `.errorType()`, which returns `Optional<ErrorType>`. Its values include `RATE_LIMIT_ERROR` and `OVERLOADED_ERROR`, so the job can tell those two failures apart without parsing text. Because the result is an Optional, it is read with `.ifPresent(...)`:

```java
try {
    client.messages().create(params);
} catch (AnthropicServiceException e) {
    e.errorType().ifPresent(type ->
        System.out.println("Error type: " + type)  // RATE_LIMIT_ERROR, OVERLOADED_ERROR, etc.
    );
}
```

The shop's job can pass `type` to the dashboard as the failure label.